**Reading page structure, including off-screen elements, in browser use**

Elements outside the viewport are absent from a default structural read in the Claude API's browser use toolset (`browser_toolset_20260801`), which covers every visible element. Including them takes the `filter` value `"all"`, while `"interactive"` narrows the read to elements that are both visible and interactive. Whichever scope applies, the output is the accessibility tree rendered as text, with a reference tag like `[ref_2]` on each element. The member that your application implements to produce it is `read_page`. This input reaches beyond the viewport:

```json
{ "filter": "all" }
```